**Q: TypeScript SDK. `toolRunner()` gave me a runner object. How do I turn that into Claude's finished answer?**

Await the runner itself. In the Claude TypeScript SDK, the tool runner (beta) runs the tools that Claude requests and sends back their results, and `await runner` resolves to the final message. With `getWeatherTool` and `calculateSumTool` already defined through the SDK's tool helpers, it looks like this:

```typescript
const client = new Anthropic();
const runner = client.beta.messages.toolRunner({
  model: "claude-opus-5-6",
  max_tokens: 1024,
  tools: [getWeatherTool, calculateSumTool],
  messages: [{ role: "user", content: "What's the weather like in Paris?" }]
});

const finalMessage = await runner;
for (const block of finalMessage.content) {
  if (block.type === "text") {
    console.log(block.text);
  }
}
```

This suits cases where intermediate messages aren't needed. To see each of Claude's messages as it comes, iterate over the runner instead.